**Delete a Message Batch: in-progress batches**

Delete a Message Batch, the Claude API endpoint at `DELETE /v1/messages/batches/{message_batch_id}`, works only on Message Batches that have finished processing. For a batch that is still in progress, a step comes before deletion: you must cancel the batch first. The order for a running batch is therefore cancel, then delete. This rule is stated for the endpoint in the beta API reference of the Message Batches API.